Sessions and environments are deleted through separate calls in Claude Managed Agents (beta), so Java code first decides which kind of object it is removing. An environment goes through `environments()`. For a session, the Anthropic Java SDK path runs from the client through `beta()` to `sessions()` and ends in `delete`, with the session's ID as the argument:

```java
client.beta().sessions().delete(session.id());
```